**Where a skill's instructions go and in what format**

When it is time to write what a Claude skill should actually do, the format is Markdown and the place is directly below the YAML frontmatter. The frontmatter is the metadata block, with fields such as `name` and `description`, that Claude uses to decide whether to load the skill. Both parts live in one file, SKILL.md, and Anthropic's "The Complete Guide to Building Skills for Claude" states the order plainly: "After the frontmatter, write the actual instructions in Markdown."